**Q: Reviewing a teammate's pull request, I see `open_telemetry=` passed to `Anthropic(...)`, once as a dict and once as a boolean. Is one of those a bug?**

Both forms can be valid. `open_telemetry` is the client option that configures OpenTelemetry tracing in the Anthropic Python SDK, and it accepts either a dict or `False`. The dict holds keys such as `tracer_provider` (which provider the client uses), `traces` (nested settings like `content_mode`) and `conversation_id`. Passing `False` switches spans off for that client.

```python
client = Anthropic(
    open_telemetry={"tracer_provider": provider, "traces": {"content_mode": "content"}}
)

quiet_client = Anthropic(open_telemetry=False)
```

Here `provider` is an OpenTelemetry `TracerProvider` created earlier in the code.